Hundreds of tasting notes for a wine club's spring mailing went to Claude as one group, and processing has finished. The developer's first draft treats the output like an ordinary array and reaches for the message in every item without looking at the outcome.

Two changes bring it in line with how the Anthropic TypeScript SDK delivers Message Batch results (a Message Batch is a set of Claude API requests processed together). First, the value returned by `client.messages.batches.results()` is consumed by async iteration, with `for await`. Second, each entry's `result.type` is tested, and `result.message` is read when that type is `"succeeded"`.

```typescript
const results = await client.messages.batches.results(batch.id);
for await (const entry of results) {
  if (entry.result.type === "succeeded") {
    console.log(entry.result.message.content);
  }
}
```

Run this after the batch's `processing_status` has become `'ended'`, which is when results are accessible.